**Finding entity relationships that may lack an agreement**

Parent-subsidiary services, IP licenses and loans are the kinds of relationships between related entities that may need a written intercompany agreement. Anthropic's claude-for-legal corporate-legal plugin points out likely gaps of this sort, on one condition: the CLAUDE.md practice profile must record intercompany agreements as partial or no. When it does, Claude identifies the entity relationships that probably need agreements as part of the entity-compliance skill's health audit, which runs with the `--audit` flag.